**CTCAE v5.0 grading in the clinical-trial-protocol skill**

CTCAE v5.0, the Common Terminology Criteria for Adverse Events, is the severity scale used by the clinical-trial-protocol skill in Anthropic's healthcare plugin. Grade 1 (mild) is asymptomatic or mild with no intervention. Grade 2 (moderate) has minimal intervention indicated and limits instrumental activities of daily living (ADL). Grade 3 (severe) is medically significant, involves hospitalization or is disabling, and limits self-care ADL. Grade 4 (life-threatening) has urgent intervention indicated. Grade 5 is death related to the adverse event.